**How can I record which of my app's customers a Managed Agents credential store belongs to? PHP SDK.**

Use the `metadata` argument when you create the vault. A vault is the object in Claude Managed Agents that holds credentials for MCP servers, and the Anthropic PHP SDK creates one through its beta namespace with `$client->beta->vaults->create`. Give it a `displayName`, and put your own end-user ID in `metadata`:

```php
$vault = $client->beta->vaults->create(
    displayName: 'Alice',
    metadata: ['external_user_id' => 'usr_abc123'],
);
echo $vault->id . "\n"; // "vlt_01ABC..."
```

Here `usr_abc123` is the identifier that your application already uses for Alice. The returned `$vault->id` is the platform's ID for the vault, and you can recognize it by its `vlt_` prefix.